"The catalog export failed," says the agent at a secondhand bookstore chain, yet the logs of the inventory service show that it answered without trouble. The agent runs on self-hosted Claude Managed Agents and reaches the inventory through a Model Context Protocol (MCP) server, a service that supplies agents with tools for other systems.

The logged response was about 11 MiB, which explains the mismatch. When an MCP server sends back more than 8 MiB, the self-hosted Claude Managed Agents server refuses the response, and what the model reads is an error rather than the tool's result. None of the book records reached the model.

The developer splits the export by store so that each reply stays within 8 MiB. Shorter replies help for a second reason: a long result that is accepted gets shortened, so the model might read only a portion of it.